**Q: My Claude Code session sometimes misses the prompt cache and I can't tell why. Where do I look?**

Check `/cost` or your status line. Claude Code 2.1.260 (September 3, 2026) added a likely cause for prompt-cache misses in two places: the output of the `/cost` command and the status line's `prompt_cache` field.

The examples given with the release were that the tool definitions changed, that the system prompt changed, or that the session sat idle past the TTL (time to live, the period a cache entry lasts). Read what it shows as a likely cause, since that is how the feature was described. You need version 2.1.260 or later, and `claude --version` shows which one you have.